"Automatic Skill Chaining: REST API + Webhooks" is a reference guide in the Zoom plugin for Claude, stored in the `general` skill's references under `partner-built/zoom-plugin` in the GitHub repository anthropics/knowledge-work-plugins. It covers workflows that need both synchronous Zoom REST operations (`zoom-rest-api`) and asynchronous event processing (`zoom-webhooks`). Under the heading "Failure Handling Minimums" it sets four requirements, one each for REST call failures, webhook ingestion, idempotency and reconciliation.